# Scope Worksheet, Filled In for a Latency Climb

Before `/claude-api hillclimb` starts editing a Claude-powered app and rescoring it on a fixed eval, the user states what may change. Below is one team's worksheet for a coding-help bot that needs faster replies.

| Candidate | In scope? |
|---|---|
| System prompt | Yes |
| Skill or instruction file | Yes, the style-guide skill |
| Tool descriptions | No |
| Model choice | Yes |
| `effort`, `max_tokens` | Yes |
| `thinking` | Yes |
| Caching | Yes |
| Agent loop / harness code | No |

The rows define what is edited each round. A team may also answer "whatever moves the target" and open them all.

**Why the model and parameter rows are explicit.** When the goal is latency or cost, model choice and API parameters such as `effort`, `max_tokens` and caching usually move the number most. They should be marked in or out and never left implied.

**Off-limits.** This team listed its tone requirement. If dropping it appeared to shorten replies, it would still stay, because the list is a hard constraint. Other typical entries are a compliance disclaimer or a tool that a contract requires. Collect the list even with a fully open scope, since there is nearly always an item for it.

**Skill wiring.** With a skill in scope, one more line is needed. Appending the file straight into the system prompt tests the content alone. Loading it through the app's real skill-discovery path additionally tests whether the model locates and uses it. Both are valid and they measure different things. This team chose the discovery path and then confirmed that its eval runner loads the skill that way.